**Which GitHub credential the Managed Agents notebooks require**

Read access to public repositories, granted through a fine-grained GitHub personal access token, satisfies the GitHub requirement in the Claude Managed Agents cookbooks (the `managed_agents` directory of anthropics/claude-cookbooks). Three places call for it. One is `CMA_use_skills_from_a_repo.ipynb`, which discovers skills from a mounted repository. Another is the vault-backed MCP example inside `CMA_operate_in_production.ipynb`. The third is the orchestrate-to-PR sidebar of `CMA_orchestrate_issue_to_pr.ipynb`. For these, the token goes in the environment variable `GITHUB_TOKEN`, alongside the usual `ANTHROPIC_API_KEY`.